A freelance marketer handles several neighborhood shops and wants a consistent layout for the monthly promotion plan he sends each owner. The content-strategy skill in Anthropic's Small Business plugin includes a sample content brief, written for a vintage clothing boutique, with a layout he can study.

The brief opens with an Executive Summary. Three sections then sort the product categories by treatment: "Push hard (next 30 days)", "Hold steady" and "Reposition / pause". After those come "Seasonal opportunity", which plans for upcoming slow and peak months, and "Recommended offers", which lists specific promotions. The example closes with a "Next steps" section covering owner approval and the handoff to the `social-content-engine` skill. An owner reading in that order gets the conclusion first, then the product decisions, the calendar and the deals.